A graduate student built a map widget for her lab's field data and tested it thoroughly in MCP Inspector, where it rendered every time. When her advisor tried it in Claude Desktop, it failed on the same query. According to the payload-budgeting reference of the `build-mcp-app` skill (mcp-server-dev plugin, anthropics/claude-plugins-official), the likely cause is payload size. MCP Inspector has no cap on tool results, but Desktop does, truncating at roughly 150,000 characters. A result that passes intact through Inspector gets replaced in Desktop by a file-pointer string, and the widget's `JSON.parse` throws. Success in Inspector therefore says nothing about size; she needs to check how long her serialized result is against the Desktop limit.